A CA key placed in a Claude Enterprise MCP tunnel deployment is visible to everyone with read access to where it's stored: `data/` under Docker Compose, or the namespace's Secrets under Kubernetes. A company certificate authority (CA) therefore doesn't belong in the tunnel stack. Generate one that serves this tunnel alone when you choose the "Your own CA" option.